**Q: Steps to create a bundle in Claude Tag and put things in it?**

A bundle is a named set of access that Claude uses wherever the bundle applies. With the **Owner** role or **Claude Tag Admin** permission:

1. Go to **Organization settings > Claude Tag**, and under **Claude's access** select the **Bundles** tab.
2. Click **Add**, enter a **Name** and, optionally, a **Description**, choose a **Color** and **Icon**, then click **Create**.
3. On the bundle's page, under **What's in it**, click **Add** and pick **Connector**, **Repository**, **Domain**, or **Plugin**.

Each item is saved the moment you add it. A connector added this way works only in the places where the bundle applies, which you set separately under **Where it applies**.